**Quick check before I install Aptus.AI - NextOS: it can't alter my account, and I need a paid-up Aptus.AI subscription, right?**

Right on the account: the Aptus.AI - NextOS plugin is read-only and makes no changes to it. You also need an Aptus.AI account with an active subscription to use the plugin. One further limit is worth knowing before you install it: the plugin never returns the full text of a law, regulation or ruling. Its reports contain short verbatim quotations and a link, and the complete document is read on the Aptus.AI platform by following that link.